Code that works with one workspace's Claude rate limits goes through the organization, then its workspaces, then rate limits. In PHP that path is `$client->organization->workspaces->rateLimits`, and in TypeScript it is `client.organization.workspaces.rateLimits`. Rust and Java use method calls: `client.organization().workspaces().rate_limits()` and `client.organization().workspaces().rateLimits()` respectively. Both C# and Go write `client.Organization.Workspaces.RateLimits`. All of these lead to the workspace endpoints of the Rate Limits API in the Claude Admin API.